An attestation can drop out of the Compliance API's Security posture response when your store never had an activity for it. One absence is not enough for the daily check to close its stand-in record; two consecutive runs without the attestation are needed. A person then reviews the closure, unless both runs gave `descriptive`, or the disappearance is explained by a newer stored activity or by another still-unresolved mismatch of this kind (row 10) on the control. A returning attestation reopens the existing record. These rules govern the row 10 placeholder, named for its row in the check's decision table.